**After I merge a skill change in our Claude Tag skills repo, do I have to re-upload anything? When do channels see it?**

No upload is needed. With the repository registered as a plugin marketplace and **Sync automatically** on, a push to the default branch syncs the updated plugin (the package holding the skill) to your organization automatically.

Channels pick up the change in new threads: the next thread in any covered channel, meaning one where the plugin's bundle applies, uses the updated skill. To see your merged change in action, start a new thread in one of those channels.